Event deltas are the Claude Managed Agents (beta) feature for previewing a response, which lets an application render text while the model is still generating it. Without them, a session's stream carries no in-progress text. The default delivery uses buffered `agent.message` events, and the session emits each of those only after the model request that produced it has completed.